To keep its container small, a tide-forecast service on Cloud Run ships without the gcloud CLI. The developer needs a plain HTTP way for the code to obtain Google's signed statement of its identity, so that it can authenticate to the Claude API.

The instance metadata server returns a signed identity token on demand from inside the workload. This is the token that Workload Identity Federation (WIF) exchanges for a short-lived Claude API access token. The request is a `GET` with one header:

```text
GET http://metadata.google.internal/computeMetadata/v1/instance/service-accounts/default/identity?audience=https://api.anthropic.com&format=full
Metadata-Flavor: Google
```

The host is `http://metadata.google.internal`, and the path is `/computeMetadata/v1/instance/service-accounts/default/identity`. In the query string, `audience` holds the value registered on the Anthropic side, and `format=full` makes the response carry the `email` claim. The token describes the service account attached to the workload, which must be a user-managed Google service account.